Efficient mode and the model allowlist are what a Claude Enterprise helpdesk checks when an employee using unified Claude, the merged chat and Cowork experience, can't pick the model they used before. The place to look is the Models page or the role's Models tab. The device policy for the Claude desktop app is checked for a different problem, being unable to add a local folder or an MCP server, and it lives in the organization's device management tool.